Comparing notes from last quarter, a developer at a fishing-gear rental shop sees that today's pop-up talks about a "reason," whereas her notes quote a sentence about a "comment." She suspects a different problem.

It is the same warning in other words. On the Security posture page in claude.ai, when a comment could not be loaded, the confirmation for clearing normally adds "Clearing also deletes any comment that couldn't be loaded." For an accepted risk on an automatic control or an information-only control, it says "reason," and the refusal messages likewise use "accepted risk" for "attestation" and "reason" for "comment." The sentence is left out for an Accepted risk or Failed attestation on an automatic control whose note says it is not in effect because the check passes. She should reload rather than clear, because the deletion cannot be undone.